`anthropic.Transport` and `anthropic.ProxiesTypes` were top-level exports of the Anthropic Python SDK in 0.x. Both were unused aliases of `httpx` types, and v1 removed them. Code that referred to them should name the types from `httpx2`, the HTTP library under v1, directly: `httpx2.BaseTransport` or `httpx2.AsyncBaseTransport` for transports, and `httpx2.Proxy` or a plain proxy URL string for proxies.